An engineering manager notices that bugs pile up on the few people who know the older modules. Everyone else hands those tickets over, because learning the code well enough to touch it would take longer than the fix is worth. He wonders whether an AI coding tool changes that habit or only makes typing faster.

Anthropic reports that for its engineers, Claude Code had an effect beyond speed: it changed what they are willing to take on. Developers at Anthropic now go confidently into parts of the codebase they do not know, to fix bugs or investigate incidents. Previously, Anthropic says, they would have delegated that work because building the needed context would take too long. Anthropic says Claude Code removes that time-intensive work of building context in unfamiliar codebases.